**Decision guide: matching government data to a Claude deployment**

Anthropic's guidance for government customers ties the choice of Claude product to the kind of data involved. The questions below follow that guidance.

*Is the data ITAR-controlled?* Anthropic directs customers with ITAR-controlled data to use Claude through Amazon Bedrock in AWS GovCloud (US).

*Is it FIPS 199 High Impact data or CUI?* Claude for Government, which is FedRAMP High authorized, can process FIPS 199 High Impact data and most Controlled Unclassified Information (CUI). Anthropic's wording is "most CUI," which stops short of covering all of it.

*Does the work need the Claude API inside a FedRAMP environment?* Two routes reach FedRAMP High: Amazon Bedrock in AWS GovCloud, and Google Vertex with Assured Workloads. The Claude API offered by Anthropic itself is not FedRAMP authorized today, and that includes Claude Platform on AWS. Customers who need FedRAMP for API work should therefore use Bedrock or Vertex.

*Does the agency handle PHI or PII?* For most other government agencies, such as state and local bodies handling protected health information (PHI) or personally identifiable information (PII), Anthropic offers a HIPAA-ready configuration. It is available to Enterprise and API customers and includes the ability to sign a Business Associate Agreement (BAA).

*Is FedRAMP authorization unnecessary for this use?* In that case Claude Enterprise is an option. Anthropic calls it appropriate for government uses that don't require FedRAMP authorization, and says its enterprise-level security features meet many standards of highly regulated industry.